**On our self-hosted Claude Managed Agents server I allowed `api.example.com` for sandbox egress. I assumed a bare hostname opens every port, so why isn't 8443 covered?**

A bare hostname in `egress.allowed_hostnames` (`CMA_EGRESS__ALLOWED_HOSTNAMES`) covers just two cases: port 443 for `https` URLs and port 80 for `http` URLs. To permit 8443, write the entry as `api.example.com:8443`. An entry that names a port allows only that port.

You may be thinking of `mcp.allowed_hostnames`, where a host listed alone does allow every port. The egress list follows a different rule.

Entries are exact public hostnames that sandboxes may reach by way of the egress gateway. The setting has no default, and it can be set only together with `egress.gateway_enabled: true`.